**Troubleshooting: Claude emits tool calls, but nothing happens**

*Symptom.* An agent on the Claude API uses Anthropic's bash, text editor or memory tool. Claude produces tool calls, yet no command runs, no file changes and nothing is saved for the next session.

*Likely cause.* The application treats these tools as if Anthropic executed them. All three are client-side tools. For that category, Anthropic defines the name, the schema and Claude's usage pattern, while the execution belongs to your harness, the code in your application that receives tool calls. The mix-up is easy to make because code execution and web search / web fetch are server-side tools that need no such handling, and computer use can sit on either side.

*What to check, tool by tool.*

- **Bash.** Claude only emits the shell commands. Confirm that your harness actually executes them. Anthropic provides a reference implementation.
- **Text editor.** Viewing, creating and editing files all go through your implementation, so confirm that one exists and is connected. A reference implementation is provided for this tool as well.
- **Memory.** Claude reads from and writes to a `/memories` directory in order to save context across sessions. You implement the storage backend, so verify that your code stores what Claude writes and serves it when Claude reads.

*Fix.* Add handling for each client-side tool that the agent uses. For bash and the text editor, Anthropic's reference implementations are a starting point for that code.